**Q: Claude Code VS Code extension says the program for this computer couldn't be found. Reinstall and done?**

That depends on what else the message says. The error means the extension found no bundled Claude Code build for your computer, and there are two cases.

If the message tells you which build the extension holds, you installed the extension package meant for another platform. Install the package made for the build your computer needs, which the message names, for example `Linux (linux-x64)`.

If the message says nothing about which build the extension holds, reinstalling is the right step. Open your editor's Extensions view and reinstall the Claude Code extension from there.